**Saw "DailyMed" in the dosing prompt for Claude. What role does it play, and will it affect my bill?**

DailyMed is the example that the medication dosing blocks give of an official copy of a medicine's label. These blocks are model-specific system prompt text, wrapped in `<medical_guidance>` tags, for questions about a child's over-the-counter dose. Every version names it, from Claude Haiku 4.5 and Claude Sonnet 4.6 to Claude Sonnet 5.6.

It matters when web search is available, for instance through the web search tool. Claude looks up the children's medicine label, then confirms what it found against an official copy of that label, "such as DailyMed." Budget for this step, because checking the label before answering adds both latency and search costs to your application.